**Why the first streamed event has no text**

A student writing her first chat interface streams replies from the Claude API. She prints whatever the first event holds, sees nothing, and assumes that Claude returned a blank answer.

That first event is `message_start`, and it contains a Message object with empty content, according to the evaluation in the Claude Cookbook's Retrieval Augmented Generation guide (July 2, 2024). Empty content at this point is expected.

The stream's sequence shows where to look. After `message_start` come the content blocks, each with start, delta and stop events. Then come `message_delta` events and a final `message_stop` event, and ping events may be dispersed throughout. Content block deltas are incremental updates, and text deltas hold the text. Her interface should therefore treat `message_start` as the opening of the message, display text deltas as they arrive, and finish at `message_stop`.